Changing the region for one Opus or Sonnet model, when Claude Code runs on Google Cloud's Agent Platform, takes that model's own variable. The name starts with `VERTEX_REGION_CLAUDE`, then gives the version, then the family. Opus endings are `_4_0_OPUS`, `_4_1_OPUS`, `_4_5_OPUS`, `_4_6_OPUS`, `_4_7_OPUS`, `_4_8_OPUS`, `_5_OPUS`, `_5_5_OPUS`, and `_5_6_OPUS`. Sonnet endings are `_3_5_SONNET`, `_3_7_SONNET`, `_4_0_SONNET`, `_4_5_SONNET`, `_4_6_SONNET`, `_5_SONNET`, `_5_5_SONNET`, and `_5_6_SONNET`. Claude Opus 4.8, for example, uses `VERTEX_REGION_CLAUDE_4_8_OPUS`.